The good-standing rule for thinking blocks in the Claude API concerns reasoning that a different account produced. A thinking block holds Claude's reasoning from an earlier turn, which your code sends back with the conversation. If the account that produced the block is no longer in good standing, the API can drop it. The request still succeeds, and the model answers without that block's reasoning. The rule covers Claude Fable and Claude Mythos models, Claude Opus 5.6, Opus 5.5, Opus 5, Sonnet 5.6, Sonnet 5.5, and Haiku 5.5.